`:ro` marks a Docker Compose volume as read-only, and it ends every volume entry in the `docker-compose.yaml` of the MCP tunnels quickstart for Claude Platform (research preview). The proxy service, `mcp-proxy`, has two:

```yaml
volumes:
  - ./config/mcp-proxy.yaml:/etc/mcp-gateway/config.yaml:ro
  - ./data:/data:ro
```

The sample MCP server, `hello-mcp`, has one:

```yaml
volumes:
  - ./hello_server.py:/app/hello_server.py:ro
```

The `cloudflared` service mounts no volumes.